# Starting a Claude API Cost Pass With No Eval

An eval does two jobs in Claude API cost optimization. It can be run to measure the baseline cost per task, and it shows whether a cheaper configuration still works. When a project has none, the two jobs have different substitutes.

## Measurement has a ready substitute

If history offers no baseline, replay a representative sample of real requests and add up the four token counts (regular input, cache writes, cache reads, output) for each task. The replay spends real API money, so its expected cost needs the developer's approval beforehand.

## Quality checking needs more care

Search the repository first, because a test suite or outcome checks for the LLM calls also qualify as a quality bar. If nothing turns up, state the absence where no reader of the report can miss it: there is now no way to tell savings from regressions. Then sort the levers.

- **Free wins** (prompt caching, input-token hygiene, loop hygiene, output-token hygiene, batch processing) reduce spend without reducing quality and are safe to propose.
- **Tradeoffs** (budgets, effort, model choice, multi-model architectures) give up intelligence for cost. Tag each one "needs an eval before applying".

## Checks that look sufficient and are not

A developer may offer to inspect outputs personally. Manual review can gate the free wins, but no tradeoff is ever cleared by it. A partial eval has a similar limit: it validates only the traffic class (distinct workload) that it covers, so levers on other paths keep the tag.

## The way forward

Building a minimal eval unblocks the tradeoff levers for the traffic class that it covers.